Two administrators share plugin duties at an architecture firm. One came back from leave and found a rendering plugin in use even though its security check had flagged it. She wants to know whether her colleague let it through on purpose.

The Claude Compliance API keeps that decision on its activity feed as `claude_plugin_security_scan_override_updated`. The activity records that an administrator allowed a plugin version despite its security scan's verdict, or that such an allowance was revoked.

```
GET /v1/compliance/activities?activity_types[]=claude_plugin_security_scan_override_updated
```

The `action` field tells the two cases apart: `allowed` means the allowance was recorded, `revoked` means it was revoked, and `unspecified` is the third possible value. If she finds an `allowed` record for the rendering plugin's version, its `actor` is the administrator who allowed it. A later `revoked` record for the same version would show the allowance being withdrawn.